Staring at a flat list of wrong answers, a data analyst at a catering company can't see why his Claude prompt misreads some supplier invoices. He has been patching them one by one. Claude Academy's Introduction to Evals course suggests sorting the failed cases two ways: by the kind of input each one is, and by the output field it got wrong. Failures that cluster on one kind of input and one field usually share a cause, such as something the prompt left out. In the course's August 2026 demo, Claude Haiku 4.5 failed 8 of 50 project reports, and five of those were reports with no risk section, all wrong on `top_risk`. That cluster traced to one gap in the prompt. Results will differ on newer models, but the analyst can group his invoices the same way.